The token limit keys are Claude Desktop configuration keys that set up a limit on each user's tokens. This limit is separate from any budget that an LLM gateway enforces, and Claude Desktop itself applies it. Claude Desktop can also warn users before they reach the token limit. Administrators should check where the limit applies when they set up these keys.